**Q: Some Zoom Team Chat channel endpoints are marked "(Groups)". Which scopes go with those, and do they come without the admin suffix?**

A: The group-based endpoints list admin-only scopes, with no unsuffixed version. The granular OAuth scopes reference in the partner-built Zoom plugin for Claude (anthropics/knowledge-work-plugins) shows three of them in its Chat Channels table:

| Endpoint | Scope |
|---|---|
| List channel members (Groups) | `team_chat:read:list_groups:admin` |
| Invite channel members (Groups) | `team_chat:write:groups:admin` |
| Remove a member (group) | `team_chat:delete:group:admin` |

The resource name changes with each action: `list_groups` for listing, the plural `groups` for inviting, and the singular `group` for removing.